Find-and-replace style edits cover almost all of the move from `anthropic` Python SDK 0.x to 1.x, and a type checker such as `pyright` or `mypy` flags nearly all of them once 1.x is installed. One breaking change does not fit that pattern. Code that still builds `HUMAN_PROMPT` / `AI_PROMPT` prompt strings must be restructured call by call into role-tagged messages. That non-mechanical step is the port from `client.completions.create()` (Text Completions) to `client.messages.create()` (Messages).